An unanticipated adverse device effect, as defined in 21 CFR 812.3(s), is any serious adverse effect on health or safety, or any life-threatening problem or death, caused by or associated with a device, if that effect, problem or death was not previously identified in nature, severity or degree of incidence in the investigational plan or application (including a supplementary plan or application). The term also covers any other unanticipated serious problem associated with a device that relates to the rights, safety or welfare of subjects. The NIH/FDA clinical protocol template in Anthropic's clinical-trial-protocol skill quotes this definition.